`hiring_decision.md`, a sample hiring report in anthropics/claude-cookbooks, splits the cost of a hire into two groups. One-time costs per engineer are the recruiting fee, onboarding, and equipment and setup. Recurring costs per engineer are base salary, benefits and taxes calculated as a percentage of salary (30% in the example), and equity value. The report then adds the one-time costs to one year of recurring costs to reach a first-year total investment. All amounts belong to the fictional TechStart Inc and are sample data.